The value `2026-10-21` appears in the documented curl example for removing a workspace member with the Claude API. It is sent in a header that the request may include or leave out, because the Delete Workspace Member endpoint (`DELETE /v1/organizations/workspaces/{workspace_id}/members/{user_id}`) lists that header as an optional string. The header's name is `anthropic-version`, so the full line in the example reads `anthropic-version: 2026-10-21`.